`provider_config.bucket_name` names the bucket when you register a Google Cloud External Storage (Anthropic's record of your bucket) with the Admin API for customer-owned storage in Enterprise Frontier Safeguards, which is in beta. The value has to be a new name, since the Terraform file from the Claude Console creates the bucket. It is 3 to 63 characters long, drawn from lowercase letters, digits, and hyphens, and its first and last characters are letters or digits. Names that begin with `goog` or include `google` aren't allowed.

```json
"bucket_name": "acme-claude-retention"
```